**Is there a Rust client for Claude, or do I have to hand-roll HTTP requests?**

You don't need to write your own HTTP layer. Anthropic has a Rust SDK for the Claude API, currently in beta, and it is published on crates.io under the crate name `anthropic`. Two commands set up a project:

```bash
cargo add anthropic
cargo add tokio --features macros,rt-multi-thread
```

The first adds the SDK itself. The second adds `tokio` with its `macros` and `rt-multi-thread` features turned on. Anthropic's starter example for Rust is asynchronous and marks its `main` function with `#[tokio::main]`, so install both crates before you write your first request.